# Inventory worksheet: auditing refusal fallback across a codebase

An organization with many repositories can audit its use of Claude's client-side refusal fallback, the SDK middleware that retries refused requests on other models, by filling in four columns per service.

**Column 1: identifier found.** Search for the name that matches the language.

| Search term | Language |
| --- | --- |
| `BetaRefusalFallbackInterceptor` | Java |
| `BetaRefusalFallbackHandler` | C# |
| `betaRefusalFallbackMiddleware()` | TypeScript |
| `betafallback.BetaRefusalFallbackMiddleware()` | Go |
| `Anthropic::BetaRefusalFallbackMiddleware` | Ruby |
| `BetaRefusalFallbackMiddleware` | Python |
| `RefusalFallbackMiddleware` | PHP |

**Column 2: platform.** Record one of the Claude API, Claude Platform on AWS, Amazon Bedrock, Amazon Bedrock (bedrock-runtime), Microsoft Foundry, Claude Models on Google Cloud (Anthropic managed) or Claude Models on Google Cloud (Google managed). Mark the row as beta whichever one applies, because the feature is in beta on all seven.

**Column 3: model.** Compare it with the feature's supported models:

- Fable: `claude-fable-5`, `claude-fable-5-1`, `claude-fable-5-2`
- Mythos: `claude-mythos-5`, `claude-mythos-5-1`, `claude-mythos-5-2`
- Opus: `claude-opus-5`, `claude-opus-5-5`, `claude-opus-5-6`
- Sonnet: `claude-sonnet-5-5`, `claude-sonnet-5-6`
- Haiku: `claude-haiku-5-5`

**Column 4: fallback list.** Write down every model that the service's list names. The middleware accepts a list of any length and any model in it, so working code doesn't prove that a choice earns credit. Flag each model that falls outside the permitted fallback models: it will answer, but at its normal price and with no credit.